Zero Trust is a security framework that replaces perimeter-based security with a simple premise: "trust nothing, verify everything, assume breach has already occurred." As Anthropic's guide on Zero Trust for AI agents describes it, three principles define the framework. The first is never trust and always verify, the second is assume breach, and the third is least privilege.